Each Python cell in programmatic tool calling, where code in Claude's sandbox calls other tools from the request, has 90 seconds of wall-clock time. Claude can budget lengthy cells when it has been told about that limit. The code execution tool version whose description passes this information along is `code_execution_20260521`. Moving to it from `code_execution_20260120` on the Claude API leaves the runtime unchanged, since the two versions share one.